**Comparing token usage across service tiers**

An organization that wants only its `priority` and `priority_on_demand` usage can select those tiers on the Claude API's beta Get Token Usage By Dimension endpoint (`GET /v1/organizations/analytics/usage`). The other selectable tiers are `standard`, `batch`, `flex` and `flex_discount`. All of these values go in the `service_tiers[]` query parameter. A separate value for each tier comes from grouping with `group_by[]=service_tier`.

```
GET /v1/organizations/analytics/usage?starting_at=2026-04-01T00:00:00Z&service_tiers[]=priority&service_tiers[]=priority_on_demand&group_by[]=service_tier
```